`async_tools.supported: true` in the Claude Models API says that a model supports async tools, which let an application answer a slow tool call immediately and supply its result later. It does not say that every such request goes through. The Claude API can still reject a request that has the `wait_20261101` tool or a `tool_result` block with `status: "running"`. One example is a call that can't be async, and another is an organization that has HIPAA readiness enabled.